**Default value of Mobile app restriction**

The Mobile app restriction setting on Claude Team and Enterprise plans defaults to No restriction, with one exception. Organizations that enable HIPAA for the first time starting December 2, 2026 begin with Block all mobile apps, so users' phones may hide the organization and later remove its saved copy. Organizations that enabled HIPAA before December 2, 2026 start with No restriction, and applying the HIPAA configuration later doesn't change the setting.